Switching from a short-term token to a long-term one, or the reverse, does not change which permissions are needed to call Claude on the `bedrock-mantle` endpoint without signing. What changes is whose permissions count: the generating IAM identity's for a short-term Amazon Bedrock API key, and the owning IAM user's for a long-term one. In either case, Claude in Amazon Bedrock requires that identity to hold a pair of permissions, `bedrock-mantle:CreateInference` and `bedrock-mantle:CallWithBearerToken`.